A platform engineer named Oluwaseun wants activity from Claude in Excel and Word to land in his hosted monitoring service. His first draft puts the service's API key in the export headers.

Claude for M365 exports telemetry from users' browsers, so those headers reach every signed-in user's browser. Managed OTLP ingest endpoints also generally do not answer browser CORS preflights. A collector in the middle solves both problems:

1. Run an OpenTelemetry Collector and point the add-in's custom collector endpoint at it.
2. Configure the `cors` block on its OTLP HTTP receiver, so that the allowed origin covers `https://pivot.claude.ai` and the allowed headers cover `Content-Type` plus any configured export headers.
3. Have the collector forward the data to the backend.

The collector makes the authenticated call to the backend, so no credential needs to appear in the export headers.